**Teammate insists `unknown` in the diagnosis header means the break isn't from our summarizer. True?**

No. A single summary-plus-tail compaction path (older turns summarized, newest turns kept) can receive three different labels in the Claude API's preserved-thinking diagnosis header: `tail_kept`, `compaction_summary`, or `unknown` with `kind=blocks_replaced`. The label depends on how much was removed in that particular conversation, so `unknown` is quite compatible with your summarizer being the cause.

For this cause, one pattern word is unreliable evidence. Look at the `kind` first, which will be `blocks_removed` or `blocks_replaced`. Then confirm with the attribution lines from the `prefix_diff.py` script, such as `messages[i..j] removed` with `messages[0]` intact, or `messages[i..j] replaced by 1 message(s)`.